Someone filing a defect against Claude Code Action, a general-purpose Claude Code action for GitHub pull requests and issues, is asked to cover several things: what the bug is, how to reproduce it step by step, the expected behavior, screenshots where they help explain the problem, and additional context. These prompts appear under the headings "Describe the bug", "To Reproduce", "Expected behavior", "Screenshots" and "Additional context". They belong to the issue template called "Bug report", which sets `labels: bug` and is stored at `.github/ISSUE_TEMPLATE/bug_report.md` in anthropics/claude-code-action.